On her new laptop, a database analyst opens the team project and sees Claude Code warn about `DB_HOST`. The shared server configuration refers to `${DB_HOST}`, which she had set only on her old machine. The server loads anyway, which confuses her.

That matches how Claude Code treats a missing environment variable in an MCP (Model Context Protocol) server's configuration. When a `${VAR}` reference names an unset variable and has no `:-default`, Claude Code warns in `claude mcp list` output and in `/mcp`, naming the variable. It still loads the server, with the literal `${VAR}` text unexpanded.

She can set the variable or add a fallback in the `${VAR:-default}` form, such as `${DB_HOST:-localhost}`.

A missing warning doesn't prove that every value was filled in: in a remote server's `url` and `headers`, some credential variables read as empty instead, with no warning.